**Haiku IDs for structured outputs? Sonnet too.**

*Building an allowlist of model strings for an extraction job. Need the Haiku and Sonnet ones that accept a response schema.*

Six models across those two families support structured outputs, the Claude Platform feature that makes Claude's response follow a JSON schema you send with the request. For Haiku there are two: `claude-haiku-5-5` and `claude-haiku-4-5-20251001`. For Sonnet there are four: `claude-sonnet-5-6`, `claude-sonnet-5-5`, `claude-sonnet-5` and `claude-sonnet-4-6`.

Of the six, only `claude-haiku-4-5-20251001` ends in a date. In the Anthropic Python SDK, the identifier goes in the `model` argument of `client.messages.parse()`, next to the Pydantic class that you pass as `output_format`.